**A source of velocity at Canto**

Higher velocity at the digital asset management company Canto came partly from handing development-related tasks to AI agents, by its CEO's account. The tasks he named were code reviews, user experience (UX) work, and quality assurance (QA). Wain Kellum, the CEO, told Anthropic during a "Voice of the CEO" interview: "Agents are also working on code reviews, UX, and QA tasks, which increases our velocity." The agents in question are Canto's own, built on Claude.